The results of a Message Batch on the Claude API are found at an address built around the batch's ID. The example response for creating a batch shows the form `https://api.anthropic.com/v1/messages/batches/{batch id}/results`. For the batch `msgbatch_013Zva2CMHLNnXjNJJKqJ2EF`, that address is `https://api.anthropic.com/v1/messages/batches/msgbatch_013Zva2CMHLNnXjNJJKqJ2EF/results`. The batch object supplies this address, after processing has ended, in its `results_url` field.